**No console errors, no requests recorded. Can I mark that pre-existing tab as healthy?**

Not on that evidence. The optional `read_console` and `read_network` members of Claude's browser use tool (`browser_toolset_20260801`) can only return entries from the moment your browser automation attached to the tab. Whatever the tab logged or requested before then was never captured.

Consider a tab that loaded, threw a script error, and made a failing request, all before your automation attached. Both reads can come back empty even though the page is broken. An empty result tells you only that nothing new accumulated in the period covered, which starts at attachment or at the previous read of that tab. It makes no statement about the tab's earlier traffic.